A long-lived organization admin credential for the Claude API should not be kept on a shared runner that executes Terraform. The Anthropic Terraform provider is not the only code with access to the environment there. Provisioners can read credentials from it, and so can external data sources and any other provider in the same configuration.